To add keyword search to a retrieval-augmented generation (RAG) pipeline, the Claude Cookbook's contextual retrieval guide from September 13, 2024 wraps a local Elasticsearch server in one Python object. Constructing that object connects with `Elasticsearch("http://localhost:9200")` and sets up the index, so no separate creation call is needed. Leaving out the name argument gives an index called `"contextual_bm25_index"`. The wrapper relies on two imports, `Elasticsearch` from `elasticsearch` and `bulk` from `elasticsearch.helpers`, and it is named `ElasticsearchBM25`.

```python
es_bm25 = ElasticsearchBM25()  # connects and creates "contextual_bm25_index" if missing
```